# Questions Claude Enterprise admins ask about the move to unified Claude

**What is changing for members?**
Chat and Claude Cowork become one experience, called unified Claude, across web, desktop, and mobile. Members used to decide between chat and Cowork before starting. That decision goes away, and conversational exchanges can sit in the same conversation as agentic work, in which Claude runs code or works with files and returns finished results.

**What should I look at to see what might shift?**
Begin with five things: the organization's total spend on Claude, the spread of that spend across members, how agentic the work is, what the money is going toward, and whether any member is hitting a spend limit. Your organization will likely have further questions of its own.

**Where do I compare a member's spend with their limit?**
On the Usage page. It lives in Organization settings of the Claude Enterprise account and places members' spend side by side with their spend limits.

**How can I learn what kind of work a team does with Claude?**
Smart reports, found in Analytics, are written by Claude and describe a team's use of Claude from a sample of that team's sessions. The feature starts switched off.

**Can I use a smart report to assess one employee?**
No. Judging individual performance and making employment decisions are outside what smart reports are designed for, and they shouldn't be put to those uses.

**Will I have to change every control?**
Not necessarily. Looking at this data lets you work out which spend controls need a change and which don't.